Reviewing a colleague's pull request, Hana notices that the HTTP client for their Plugin rollout tool sends no beta header, and she wonders whether the calls will work against their Claude Enterprise organization.

The tool calls the Set Plugin Installation Setting endpoint of the Claude Plugins API, `POST /v1/organizations/plugins/{plugin_id}/installation_settings/{target}`. This endpoint accepts the header `anthropic-beta: ce-plugins-2026-09-01` but does not require it. There is one condition: a request without that header must send `anthropic-version`, for example:

```bash
-H 'anthropic-version: 2026-10-21'
```

Hana's check is therefore simple. If the client sends `anthropic-version`, leaving out the beta header is fine. If it sends neither header, she should ask for a fix. The Plugins API is available only to Claude Enterprise organizations, and not to those with HIPAA readiness enabled.